Tracing an automatically raised limit back to its origin means finding the spend-limit increase request that was approved automatically and set it. Such requests carry tagged IDs that begin with `slir_`. The Anthropic Terraform provider exposes this ID through its `anthropic_effective_spend_limits` data source, in the attribute `items.auto_raise.spend_limit_increase_request_id`.

```hcl
data "anthropic_effective_spend_limits" "report" {}

output "request_ids" {
  value = [for r in data.anthropic_effective_spend_limits.report.items : r.auto_raise.spend_limit_increase_request_id if r.auto_raise != null]
}
```